**Letting searches run freely while saves still get a confirmation**

Tomás runs a recipe website, and his MCP server gives Claude a single tool that both searches recipes and saves one to a cook's list. A tester complains that she must approve every search in chat. She could always allow the tool, but then saves would go through unasked as well.

The prompts appear because Claude is in Manual mode, in which it asks the person using it in chat to confirm before it uses a tool. The person can choose to always allow a tool, so what a tool bundles together matters. An MCP server should put reading data and changing data in separate tools. With one read-only search tool and one save tool, the tester can always allow the lookups and still confirm each change to her list.